If a self-hosted Claude Managed Agents server won't come up after a configuration edit, check three things. Does the error point to a spot in the settings file? The key there may be one the server doesn't recognize, which blocks startup. Did a setting meant only for the environment end up in the file? Those settings carry the "Environment only" label. Is a setting left over for a provider, store, or secret manager that you aren't using? Those carry labels such as "`bedrock` only", and the server refuses to start when they are set for the wrong one.